Signing keys for Sign in with Claude (beta) rotate, so a set of keys an app fetched earlier may not include the one that signed a new ID token. Hand-written verification allows for this: on a miss it gets the keys again, and it rejects the token if the fresh set has no match either. A match means the key agrees with the header on both `kid` and `alg`, and the keys come from the discovery document's `jwks_uri`.